**Q: Right now I `raise` as soon as any tool call from Claude looks bad, which throws away the good ones in that turn. Better pattern for Python?**

Reject per block. When one `tool_use` block has invalid input or a path outside the project root, record an error `tool_result` for it and move on to the others:

```python
tool_results = []
for block in tool_uses:
    problem = check(block.input)  # your validation; None if fine
    if problem:
        tool_results.append({"type": "tool_result", "tool_use_id": block.id,
                             "is_error": True, "content": problem})
        continue
    tool_results.append({"type": "tool_result", "tool_use_id": block.id,
                         "content": run_tool(block.name, block.input)})
messages.append({"role": "assistant", "content": response.content})
messages.append({"role": "user", "content": tool_results})
```

`check` and `run_tool` are your own functions, and a file tool should receive the resolved path. This code runs only after `stop_reason` is confirmed as `tool_use`. The history for the next Claude API request gets the assistant turn first, then one user message holding every result, errors included.